Twenty-four tools, 23 of them with names that start with `get_`, make up the tool list of a Claude connector for Public investment portfolios. The single name outside that pattern is `check_setup`, while `get_option_chain` and `get_bond_details` are examples of those that follow it. This list belongs to Public Holdings, found in the Claude marketplace.